**Why would anyone mirror the Claude Enterprise MCP tunnel chart into a private registry? Seems like extra work for our older Argo CD.**

Before version 3.1, Argo CD deploys the chart through a source with a `chart` field, and such a source accepts only a version. You have no place to put the digest you verified, so pinning by digest isn't possible.

Mirroring closes that gap. Copy the verified chart to a registry you control, make sure that registry has immutable tags, and set the exact version in the Application. Since the tag can't be changed, that version keeps referring to the chart you checked.

From Argo CD 3.1 onward, you can use Anthropic's `oci://` source with the chart digest in `targetRevision` instead.